**"Disabled or revoked": which CMEK error is this?**

A log line reading "Customer-managed encryption key is disabled or revoked. Re-enable the key to restore access." tells you that Anthropic called your key management service and was refused. The state of the key is the first thing to look at, and the second is whether someone removed Anthropic's access to it. Be aware that two limits apply once access comes back after the repair. On Claude Platform, this message belongs to the 400 error `cmek_key_disabled` for customer-managed encryption keys (CMEK).